"How Warp builds self improving agents on Claude" presents Warp's approach to evaluating feedback signals and deciding what an agent should learn versus ignore. The on-demand webinar, which features Warp founder and CEO Zach Lloyd with Anthropic's Applied AI team, lists this material as "Frameworks you can steal", offering it for other teams to reuse with their own agents.